**Two routes to an "unblocked" Purview label in the Claude Compliance API**

A Microsoft Purview sensitivity label can leave an organization's list of blocked labels because it was removed individually or because the tenant was unlinked. The Claude Compliance API reports both cases with the same value, `"unblocked"`, so that value alone does not distinguish them. Putting a label on the list is reported as `"blocked"`, and `"unspecified"` can also appear. These values belong to the `action` field of the `org_purview_sensitivity_label_updated` activity in the `GET /v1/compliance/activities` feed.